**Synced plugins in Claude Code**

A synced plugin is a plugin on a member's claude.ai account that reaches Claude Code from that account. It arrives in Cowork, and in terminal sessions where the member signs in with their claude.ai account on Claude Code v2.1.273 or later. Developers whose terminal sessions don't sync from a claude.ai account need another route, so a Team or Enterprise organization should use Claude Code managed settings for them.